**Once a GitHub token matches a federation rule, what decides who it becomes and what it gets?**

*I inherited our Claude Admin API setup script (Python) and I'm trying to read the rule.*

Look at four arguments of `client.beta.organization.federation.rules.create`. Here `sa` is the service account created earlier:

```python
target={"type": "service_account", "service_account_id": sa.id},
workspace_id="wrkspc_...",
oauth_scope="workspace:developer",
token_lifetime_seconds=600,
```

`target` names the identity. The other three set the resulting access: the workspace it applies to, the OAuth scope, and a token lifetime of 600 seconds.

Naming a workspace on the rule doesn't place the service account in it, and token exchange works only when the account is in that workspace. If you rerun the script, creating the rule takes an `org:admin` OAuth token; API keys are rejected.